**Correcting and committing intent.md**

A drafted `intent.md`, the proto-spec that Claude writes in Anthropic's AI-native SDLC playbook, goes through two closing steps. First, the originator corrects anything Claude misunderstood. Then the file is committed to the intent home, the shared and version-controlled location for these files. Author and timestamp join the record at that commit, and the product owner picks the idea up from there.